`memories.update` with only a new `path` renames a memory, a text file in a Claude Managed Agents memory store (public beta). The memory version (immutable snapshot) recorded for the rename has `operation` set to `"modified"`, as it would for a `content` change or for an agent's write to the mounted store. `"created"` is produced by `memories.create` at a new path. A Python SDK rename:

```python
client.beta.memory_stores.memories.update(
    mem.id,
    memory_store_id=store.id,
    path="/archive/2026_q1_formatting.md",  # rename
)
```

Renaming onto an occupied path returns `409 memory_path_conflict_error`.